`text` blocks are what Anthropic's Python async tool loop tutorial program prints from each Claude Messages API response. In a typical run, `claude-opus-5-6` calls `run_tests`, waits for the result, and reports the failed test. It waits either by calling the `wait` tool or by ending its turn, and the loop copes with both. Because the stand-in tool sleeps for 10 seconds, the report arrives after a pause, and its wording changes between runs.

```python
for block in response.content:
    if block.type == "text":
        print(block.text)
```